A federation rule that grants the `org:admin` scope is what an admin creates so an automated job can manage a Claude Console organization with a token. The rule is part of Workload Identity Federation (WIF), the route for jobs whose platform has an identity provider. Such jobs use WIF rather than the `ant` CLI sign-in, which is intended for a person working at a terminal.